**Q: We develop against Sonnet only. Is running our Agent Skill on other Claude models before release just busywork?**

It is part of the recommended pre-sharing checklist, so a Sonnet-only run leaves the testing incomplete. The testing checks for an Agent Skill are:

- At least three evaluations have been created.
- The Skill has been tested with Haiku, Sonnet and Opus.
- It has been tested with real usage scenarios.
- Team feedback has been incorporated, if applicable.

In your case, add Haiku and Opus runs to what you already do on Sonnet, then confirm that you have three or more evaluations and have tried the Skill on real usage. Only the team feedback item is conditional; the other three are listed without exceptions.